# Troubleshooting: resumption errors in the Claude Messages API

These entries cover requests to the beta Messages API (`POST /v1/messages`) that try to continue a paused response using `resumption.token`, the token returned with that paused response. All four errors have HTTP status 400, so the status cannot tell them apart. Read `error.details.error_code` in the response body. These specific codes exist alongside the general HTTP errors that any API method can return.

### `resumption_token_invalid`

*Cause:* the value in `resumption.token` is malformed, or Anthropic did not issue it.

*Fix:* copy the token from the paused response and send it without any change.

### `resumption_token_required`

*Cause:* `resumption` is enabled, and in that state nothing but a token can continue this response.

*Fix:* supply the paused response's token. When that response has no token, two options remain: begin a new turn, or disable `resumption`.

### `resumption_request_changed`

*Cause:* one of two mismatches occurred. Either a field that has to stay the same differs from the paused request, or the blocks appended to the request are not the complete blocks returned before the pause.

*Fix:* check the error message, which names the first field that differs. Restore the original value, or send the complete blocks.

### `resumption_token_unusable`

*Cause:* the request could not continue from the supplied token.

*Fix:* start a new turn by removing both the token and the blocks that were appended. On a Thread, create a new Thread.